**I thought MCP tunnel setup always demanded a token. We use our own CA with Docker Compose on Claude Enterprise, so do I still need one?**

Not always. When setup needs no token, as with your own certificate authority (CA), run only this from the first host's deployment directory:

```bash
docker compose run --rm -T setup
```

If you got a new setup token, use the prompting version, which passes it as `API_TOKEN`:

```bash
(
  printf 'Setup token: '; read -rs API_TOKEN; echo
  export API_TOKEN
  docker compose run --rm -T -e API_TOKEN setup </dev/null
)
```

Run neither on an added host, where setup can add a second CA to the tunnel and replace that host's certificate. For research preview tunnels, release 3.0.0 or later is required.